# Retention in Claude Enterprise: one window, two records

Retention is how long conversation content is kept before deletion. In Claude Enterprise the default keeps content indefinitely, until the organization or its members delete it. A custom window deletes content automatically on a schedule, with 30 days as the shortest option and no zero-retention choice.

The window is a single organization-wide number. It should therefore come from the data-governance policy that the company already has for this class of content, and the owner of that policy should approve the number before anyone sets it.

One number for everyone creates a trade-off. When a regulated function needs a shorter window than other teams would like, the shorter window applies to all of them. The affected teams should be told about this plainly.

A short window limits what members keep. It does not empty the compliance record, because data reached through the Compliance API, the content-carrying record of activity feed events, chat data and file content, has its own retention model:

- Activity feed events and remote session transcripts are kept for six years regardless of the window. Remote sessions are those run on Anthropic's servers and not on a member's machine.
- Local session transcripts from Cowork and Claude Code follow the custom window when a finite one is set, and are kept for six years when it is not.

Timing matters as much as the number. An organization that shortens its window later erases history that members built up under the old one, and deleted content does not come back. The window should be agreed once, before members accumulate work under a number that will need to change.